**Four mistaken beliefs about tools in Claude Managed Agents**

These corrections apply to Claude Managed Agents under the beta header `anthropic-beta: managed-agents-2026-04-01`. An *agent* is a definition of model, system prompt and tools, and a *session* is a run started from an existing agent.

*"I can start a session first and decide on tools later."* A session needs an agent that already exists, and `tools` is a top-level field of that agent. A session can replace the agent's tools through the `agent_with_overrides` form of its `agent` field, but the replacement lasts for that session only.

*"Built-in tools are chosen when the environment is created."* The choice is made in the body of `POST https://api.anthropic.com/v1/agents`. Its `tools` array holds an entry with `"type": "agent_toolset_20260401"`, and that entry determines which built-in tools the agent may use.

*"`enabled` is a single switch for everything."* The field has two possible homes inside the toolset entry. In `default_config` it is the default for the whole toolset. In an item of the `configs` array it applies to the one tool that the item names:

```json
{
  "type": "agent_toolset_20260401",
  "default_config": { "enabled": true, "permission_policy": { "type": "auto" } },
  "configs": [{ "name": "web_search", "enabled": false }]
}
```

*"The `auto` policy means that calls never wait for me."* With `"permission_policy": { "type": "auto" }` in `default_config`, a tool call can pause until someone approves it. If no person is watching the run, the answer to a paused call should be `deny`. Replying `allow` to every paused call is never the right handling.